A hobbyist building a doorbell that notices parcels is stuck before writing any code. Tutorials mention many different model names and letter suffixes, and he doesn't know which one to start from.

Choosing and comparing Ultralytics models, in Platform or in code, is the purpose of the `yolo-models` skill in the Ultralytics YOLO plugin for Claude. It covers two decisions he has to make. The first is the model family, where the skill's listing names YOLO26, YOLO11, YOLOv8, YOLO-World, YOLOE, SAM, SAM2, FastSAM, RT-DETR and YOLO-NAS. The second is the size, written as one of the letters n, s, m, l or x, which accounts for the suffixes he keeps seeing. With the plugin added to Claude, this is the skill meant for his family-and-size question.